`api_key_requester_unconfirmed` and `sandbox_egress_restricted` are the two error codes that the Claude API's Enable API Key endpoint pairs with HTTP status 403. That endpoint is `POST /v1/organizations/api_keys/{api_key_id}/enable` in the beta organization API, and its job is turning a disabled key back on. Either code is delivered in the response body under `error.details.error_code`.